An engineering lead at a logistics firm has one Claude Managed Agents agent under Terraform and wants it to share work with other agents. He is looking for the part of the configuration where that cooperation is set up.

That part is `multiagent`, the optional multiagent orchestration attribute of the `anthropic_beta_agent` resource in the Anthropic Terraform provider. It has two optional nested blocks. The first, `coordinator`, holds an `agents` list of the agents that the coordinator may spawn as session threads. The second, `multiagent_20261001`, holds three settings named `advisor`, `subagents` and `workflows`. The provider's example configuration uses the second block to turn on workflow runs:

```terraform
multiagent = { multiagent_20261001 = { workflows = { enabled = {} } } }
```

The provider is in public beta, and Anthropic warns that breaking changes may require updates to a configuration.